Before writing any offboarding code for a veterinary-clinic scheduling app, a developer wants to try disconnecting one test customer's Claude billing from a terminal.

The Claude API's unlink endpoint for Linked billing, part of the Claude Platform OAuth beta, takes one cURL call. Put your operator service account's access token in `ANTHROPIC_AUTH_TOKEN`, the customer's user profile ID in the path, and your app's client ID in `oauth_app_id`:

```bash
curl https://api.anthropic.com/v1/user_profiles/uprof_01HV9Z/unlink \
  -H "authorization: Bearer $ANTHROPIC_AUTH_TOKEN" \
  -H "anthropic-version: 2026-10-21" \
  -H "anthropic-beta: user-profiles-search-2026-08-30" \
  -H "content-type: application/json" \
  -d '{"oauth_app_id": "clid_01ABcDeFgHiJkLmNoPqRsTuV"}'
```

The call ends every connection of your app on that profile and returns `revoked_connection_ids`, empty if none was active. Leaving out the beta header gets a `404`. Unlinking stops new requests that bill the customer until you exchange the code of a new approval.